**Q: I'm an admin and just added Google Calendar to Claude Tag. How do I check that it shows up?**

Open a channel where the connector is on, start a new thread, and send this message:

```text
@Claude what can you access from this channel?
```

Claude replies with a list of what it can reach from that channel. The same check works for all three Google services that Claude Tag connects to: Google Drive, Google Calendar, and Gmail.

Two conditions matter. The channel has to be one where the connector is on, and the message should go in a new thread, because new threads pick up the connector on their own. An existing thread needs you to ask Claude to use the service by name.